Billing tickets and technical tickets raise different distinctions, and a developer routing them with Claude might want a separate prompt for each. Writing one prompt per parent path, such as Billing Questions or Technical Issues, keeps every classification focused on its own context, which can raise accuracy and handle requests with more nuance. This benefit is the advantage of the hierarchical classification approach, where a tree of intents has classifiers at each level.